Owen's Claude Code mod supplies three settings through its `settings.read` hook. Two take effect and the third doesn't, which puzzles him because they come from the same code. In the debug log, written with `claude --debug`, he finds a line of this form:

```text
settings.read: the answer for <key> is no value the key can hold; the settings' own value stands
```

Claude Code refused the value a hook returned for the named key because it didn't fit that key's schema, for example by type or by range. The refusal covers that key alone, which is why his other two settings work. For as long as the value doesn't fit, the key keeps what was merged from the settings sources before any hook answered, which the line calls the settings' own value. The hook responsible may be his or another mod's.